Priya runs a small Model Context Protocol (MCP) server for her climbing gym and wants members to see a little panel with a button instead of plain text replies. She isn't sure which files the visual part needs.

MCP Apps, which adds interactive UI to MCP servers, fits this. The UI of an MCP App has two pieces: an HTML page such as `mcp-app.html`, and a TypeScript module such as `src/mcp-app.ts`. The module uses the `App` class to communicate with the host, the application that renders the UI. The page pulls the module in with a script tag:

```html
<!-- mcp-app.html -->
<!DOCTYPE html>
<html lang="en">
  <head>
    <meta charset="UTF-8" />
    <title>Get Time App</title>
  </head>
  <body>
    <p>
      <strong>Server Time:</strong>
      <code id="server-time">Loading...</code>
    </p>
    <button id="get-time-btn">Get Server Time</button>
    <script type="module" src="/src/mcp-app.ts"></script>
  </body>
</html>
```

Priya keeps her markup in the HTML file and writes the host communication in the TypeScript file.